**Q: Which reports can an app pull with the Zoom Events reports scope?**

Six. The Zoom classic OAuth scopes `zoom_events_reports:read` and `zoom_events_reports:read:admin` are each associated with the same set of report APIs, according to the classic scopes reference in the Zoom plugin of Anthropic's knowledge-work-plugins repository:

- Get session attendance report
- Get custom report
- Get chat transcripts report
- Get event survey report
- Get event attendance (Live or Lobby) report
- Get event registrations report

Attendance shows up twice, once for a session and once for the event's Live or Lobby attendance. The plain scope is described as "View Zoom events report" and the `:admin` scope as "View Zoom events reports".